**Q: I'm new to vaults in the Claude API. When I delete one, how do I tell the API which vault I mean? Does it go in a JSON body?**

It goes in the URL. The beta Delete a Vault endpoint, `DELETE /v1/vaults/{vault_id}`, has a single path parameter named `vault_id`. It is a string holding the unique identifier of the vault to delete. You can recognize a vault ID by its `vlt_` prefix, as in `vlt_011CZkZDLs7fYzm1hXNPeRjv`.

For that vault, the request URL on the Claude API is:

```
https://api.anthropic.com/v1/vaults/vlt_011CZkZDLs7fYzm1hXNPeRjv
```

The documented curl examples send no request body at all. They put the ID in the path, use `-X DELETE`, and add headers such as `anthropic-beta: managed-agents-2026-04-01`.